**Opting in to training outside the usual permission**

Allowing chats to improve Claude is not the only voluntary way for consumer data to reach Anthropic's model improvement work. A user of Claude Free, Pro or Max, or of Claude Code on one of those accounts, can also explicitly opt in to training by other means, after which Anthropic will use their chats and coding sessions, including for improving its models. The example that Anthropic gives of such an opt-in is joining its Trusted Tester Program.